A sports app posts a written recap seconds after each match ends, and it also rewrites its archive of past seasons. The developer hopes that one Claude API setup can make both jobs quick and cheap.

The two jobs need different features. Fast mode gives up to 2.5x higher output tokens per second at a premium price, which fits the post-match recap. The Batch API processes large volumes of requests asynchronously at 50 percent off input and output tokens, which fits the archive. Fast mode is not available with the Batch API, so each workload gets either the speed or the discount.

On Claude Opus 5.6, the standard price is $4 input and $20 output per million tokens. Fast mode costs $8 and $40, and batch costs $2 and $10. Fast mode's platform availability is listed separately for each model.